**How the tool runner orders computer actions**

The tool runner in the Anthropic TypeScript SDK, `beta.messages.toolRunner()`, executes the computer toolset (`computer_toolset_20260801`) actions of one turn in order. As soon as one of them fails or is refused, the runner stops and does not run the computer actions that follow it in that turn. The stop is limited to computer actions: any other tools that the model called in the same turn still run.